A platform engineer named Tomás is connecting Claude to a remote MCP (Model Context Protocol) server that sits behind a gateway. His notes list six fixed values that his test script attaches to each call: a key, a routing value, and several bits of client metadata. He wonders whether Claude can send them all.

Claude sends fixed values like these as request headers on a custom connector, which is a remote MCP server added to Claude by its URL. The limit is four: a custom connector can have up to four request headers, entered in the **Add custom connector** dialog. Tomás has to cut his six down to four or fewer before he adds the connector. In the dialog he enters each header's name and value, repeats for the remaining ones, and clicks **Add**. It pays to settle the list first, because request headers can't be changed after the connector is added.